The Bedrock pricing guide is AWS's pricing documentation for Amazon Bedrock. Its address is https://docs.aws.amazon.com/bedrock/latest/userguide/bedrock-pricing.html, on the AWS documentation site. The guide is one of the pricing resources for teams that run Claude models on Bedrock's `bedrock-runtime` endpoint. It is a separate resource from the Amazon Bedrock pricing page, which has its own URL, https://aws.amazon.com/bedrock/pricing/.